# Why MCP Ties Final Status to Conformance Tests

The Model Context Protocol (MCP) specification is written in English, and each SDK maintainer turns that English into code. Every such translation can drift from what other maintainers wrote. SEP-2484, "Require Conformance Tests for Standards Track SEPs to Reach Final Status", addresses that drift. A SEP is a numbered MCP proposal. This one is of the Process type, was created on 2026-03-27 by Paul Carleton, and has reached Final status.

When SEP-2484 was written, nothing kept the conformance suite, the executable tests for MCP implementations, in step with the specification. Maintainers implemented a finalized proposal from prose. Tests came later, if they came at all, and sometimes showed that two "compliant" SDKs disagreed. A lagging suite also meant that an SDK could score "100% compliant" under SEP-1730, the SDK Tiering proposal, while lacking major features.

The existing reference implementation requirement did not close the gap. A reference implementation proves that a feature can be built, and it represents one valid interpretation. A conformance test states what all implementations must do, with the normative requirements written as executable assertions. A Rust maintainer learns little about correctness from a TypeScript reference implementation, whereas a test gives a precise answer or exposes an ambiguity in the spec.

SEP-2484 therefore adds a gate to the `Accepted → Final` transition. A Standards Track SEP that changes observable protocol behavior stays out of `Final` until a conformance scenario covering its normative requirements, together with a traceability file, is merged into the conformance repository. The suite then grows at the same rate as the spec.

The text of SEP-2484 is kept as a historical record of the accepted design. Later protocol changes are not reflected in it, so the current specification and its changelog are authoritative.